# How to set up claude-tag-plugins and run a script

The GitHub repository anthropics/claude-tag-plugins holds plugins that connect the @claude agent to common SaaS services. Some plugins bundle executable helper scripts, and these steps get one running locally.

**1. Have the two tools available.** The bundled scripts use `curl` and `jq`, which are the repository's only runtime dependencies. No package manager setup is needed.

**2. Clone the repository.**

```sh
git clone https://github.com/anthropics/claude-tag-plugins.git
cd claude-tag-plugins
```

**3. Export the service's environment variables and run the script directly.** This is how a script is tested against a real service. The example in the repository's CONTRIBUTING.md uses the enterprise-search plugin, with placeholder values:

```sh
export GLEAN_BASE_URL="https://your-company-be.glean.com"
export GLEAN_API_TOKEN="your-token"
enterprise-search/skills/enterprise-search/scripts/es_search.sh "test query"
```

**4. Read the exit code.** The contributing guidelines require every script to exit `0` on success and `1` on any request or API error, with the error message written to stderr. Scripts must also be executable (`chmod +x`) and written in POSIX `sh` or `bash`, depending on nothing beyond `curl` and `jq`.

The token in step 3 arrives through an environment variable, and the same approach governs `SKILL.md`, the file in each plugin that holds the connection guide and core operations. That file describes how Claude should authenticate and call the service's API, and it must reference credentials as environment variables. Hardcoding them is never allowed.